**Client metadata document validity in MCP authorization**

A client metadata document describes a Model Context Protocol (MCP) client to an OAuth authorization server. Its `client_id` must be identical to the URL the document is served from, including any trailing slash. Its `redirect_uris` must contain the redirect URI that the authorization request uses. For a loopback IP address, authorization servers should accept any port, but some compare the port too, so a port difference can still cause a failure.